Daniel, a regional sales director, wants help writing a message about new quarterly targets but worries that a first version might sound too stiff, or land in his workspace before he has seen it. The `draft-announcement` command of the partner-built Slack plugin in anthropics/knowledge-work-plugins includes a review step for that reason. After composing the announcement, Claude is told to present it to the user and offer to adjust three things: tone, length, or formatting.

Nothing is created in Slack at this stage. The command has Claude create the Slack draft only once the user approves the text. Daniel can read the proposed wording, ask for a shorter or more casual version, look at the revision, and give his approval when it reads the way he wants.